**Purpose-based hook organization**

Purpose-based organization is a hook layout for Claude Code plugins that keeps one `hooks.json` and sorts the scripts under `hooks/scripts/` into subdirectories by functional purpose. In the example given by the plugin-structure skill (plugin-dev plugin, anthropics/claude-plugins-official), `security/` holds `validate-paths.sh`, `quality/` holds `lint-code.sh`, and `workflow/` holds `notify-team.sh`, among others. The skill recommends the pattern for many hook scripts, clear functional boundaries and team specialization.